An error `tool_result` is the in-conversation reply to an invalid tool call on the Claude API. It sits in a `user` message, points at the faulty `tool_use` block through `tool_use_id`, explains the defect in `content`, and sets `is_error` to `true`. Claude can then issue the call again with the missing information included.

```json
{
  "role": "user",
  "content": [
    {
      "type": "tool_result",
      "tool_use_id": "toolu_01A09q90qw90lq917835lq9",
      "content": "Error: Missing required 'location' parameter",
      "is_error": true
    }
  ]
}
```